Timing decides which custom Skills get an automated security scan in a Claude Enterprise organization. A Skill that a member uploads or edits in claude.ai or Claude Cowork once scanning is active is covered. One that was sitting in the organization beforehand is not. The switch that activates the feature sits on the **Policy settings** page within **Organization settings** in claude.ai and is labeled **Plugin security scanning**.